The `display` field on the Claude API thinking configuration can stream progress notes, the short notes that a model writes between tool calls. This option is meant for an agent UI, where the user watches a loop of tool calls and would otherwise see stretches of nothing. Only some models write these notes, so the Thinking documentation should be checked for the models and the value to use.